A general counsel at a small private company finished setting up her legal assistant last week. Today one of its drafts takes a position she would not take, and she wonders whether setup went wrong.

The corporate-legal plugin in Anthropic's claude-for-legal GitHub repository expects this. Its cold-start-interview skill builds a practice profile, the config file that records how a legal team works. The skill tells Claude to close setup with a note headed "Your practice profile learns." According to that note, when a skill's output feels off, that is usually a position to tune, and the output will say which one. Her next step is to read the draft for the position it points to and adjust it.

The note also sets expectations on timing: "Ten minutes of setup gets you a working profile. A month of use gets you one that reads like you wrote it yourself."